Which computer tool version should a Claude Haiku 5.5 request name? Keeping `computer_20250124` from a Claude Haiku 4.5 setup leads to an error, so that version has to go. A team running on Amazon Bedrock can pick either of two versions, `computer_20251124` or `computer_toolset_20260801`. The general replacement, and the one to use when not relying on the Bedrock option, is `computer_toolset_20260801`.